**Did we really spend forty-one thousand dollars?**

*I'm new to this and slightly panicking. A cost row from the Claude Enterprise Analytics API says `"41280.000000"`, and I put $41,280 in my draft report. That seems far too high.*

That row is $412.80 USD. The Claude Enterprise Analytics API returns currency amounts as decimal strings denominated in cents, so you parse the string as a decimal and divide by 100 to get dollars. In Python, using the standard library:

```python
from decimal import Decimal

dollars = Decimal("41280.000000") / 100  # 412.80 USD
```

Use a decimal type as shown here. Binary floating-point parsing, such as Python's `float()`, should be avoided for values that might exceed several million dollars.